A fraud investigations manager at a regional bank had heard that some teams were putting an AI assistant to work on financial crime cases, and she wanted to watch someone explain it before raising the idea with her director. She had missed the conference where it was discussed and needed something she could view on her own schedule.

The talk she was looking for is "Fighting financial crime with Claude Cowork," a session at Code w/ Claude 2026. It was about leveraging Claude Cowork to optimize high-stakes workflows and fight financial crime, which is the kind of work her team does. A recording is offered on the session's claude.com page, https://claude.com/code-with-claude/session/ldn-ext-fighting-financial-crime-with-claude-cowork, under the "Watch recording" link.